A support manager at a software company notices that her new chats show "Auto" where she expected the model her admin had picked. A developer down the hall, working in Claude Code, still starts on the admin's choice. Both belong to the same Claude Enterprise organization.

The difference comes from the model router, which is in beta. When an organization turns it on, Auto becomes the default in the unified Claude experience for members who have it. Auto takes the place of the organization default model or the custom role default model there. The router doesn't remove the configured default: that model still applies in other products, Claude Code among them. An admin checking such a report should first see whether the model router (beta) is on and whether the member has Auto.